Choosing the moment to shorten a Claude tool runner's history, instead of waiting for a token threshold, is called compaction on demand. One call on the beta runner makes it compact ahead of the next turn, provided the required beta header is set. In C# and Go that call is `CompactBeforeNextTurn()`, in TypeScript, Java and PHP it is `compactBeforeNextTurn()`, in Ruby `compact_before_next_turn`, and in Python `compact_before_next_turn()`.

```typescript
runner.compactBeforeNextTurn();
```